**After the customer runs the setup, in an API-driven flow**

Ten minutes is how long to hold off when the customer's bucket is on Google Cloud Storage, because the grants need that time to take effect. For Amazon S3, the customer's word that the setup has run is the cue to proceed. What comes next has no customer-specific procedure, and it matches what you'd do for your own bucket. With the Claude Platform Admin API, that step for an Enterprise Frontier Safeguards (EFS) bucket is activating it.